**Q: New to this. If a source gives me EBITDA for Squarespace, can I just line it up against free cash flow and work out a multiple?**

The synthetic analyst note in the knowledge wiki example data of anthropics/claude-quickstarts, written for the demo and not real research, advises against that. It discusses two EBITDA measures: Consolidated EBITDA as defined in the Credit Agreement, and the adjusted EBITDA that Squarespace reports itself. The note says neither one is comparable to unlevered free cash flow, which it describes as the metric the company's advisors emphasize. Its warning reads: "Investors comparing leverage math across sources should check which definition is in play before quoting a multiple." In practice, find out which of these three measures each source is using first.